**What does one round of eval hill-climbing look like?**

*Steps only, please. Claude-powered app, fixed eval. What's the loop, and when does it end?*

Hill-climbing, the iterative process behind `/claude-api hillclimb`, cycles through four moves:

1. Run the eval.
2. Read the failures.
3. Change something in the codebase.
4. Run the eval again.

You repeat that cycle until one of two things happens: the score stops moving, or the budget runs out. The eval stays fixed throughout, and the app's code is what changes between runs. The mechanics are simple, and whether they pay off depends on how carefully you read the failures and track each change.